**Trust Center updates and other data-handling channels**

The Anthropic Trust Center has a Subscribe to updates option that Claude Team and Enterprise admins can click to follow Anthropic's underlying documents. It is one of several channels for tracking changes in how Anthropic handles data. Admins can also follow the Help Center release notes and in-product notifications, and keep an eye on the Privacy Center and the Commercial Terms. A change in data handling is a reason to revisit the organization's AI use policy early.